**Worked Example: From a Budget File to a Shared Page with the Zebra BI Plugin**

Suppose an analyst has a budget workbook in SharePoint and wants colleagues to read its findings on one page. Four skills of the Zebra BI plugin for Claude, as described in its marketplace listing, cover the job.

**Finding the data.** The data-source skill resolves a dataset once and remembers it. An Excel file in SharePoint/OneDrive is one of the inputs it accepts. A local CSV or Excel file would also qualify, as would a Power BI semantic model reached through a Power BI/Fabric MCP. The skill profiles the dataset too, looking at properties such as encoding and date order.

**Telling the story.** With data-story, the dataset becomes an IBCS data story, IBCS being the style that Zebra BI visuals follow. The story is told in the conversation and consists of one key message, supporting messages, and one Zebra BI dashboard with a chart for each.

**Making the page.** The story-artifact skill converts that story into one shareable Claude artifact page with its Zebra BI charts. Colleagues who open it see the key message, the KPIs (key performance indicators), one section per supporting message with its chart, and where to look next.

**Setting the brand.** If the analyst also wants branded files, story-brand sets the brand in which data stories are dressed: the PDF, the PowerPoint deck and the Excel workbook around the Zebra BI charts. The same skill sets the voice in which the narrative is written.